**Q: The `iss` claim in our tokens is an internal-only hostname, and the provider sits behind our firewall. Must we build a public proxy and rename the issuer to use Claude API federation?**

Neither step is needed. When you register the federation issuer for Workload Identity Federation, set its JWKS source to `inline` and upload the key set, meaning the public keys that verify your JWT signatures. That mode exists for providers not reachable from the public internet, such as a private Kubernetes cluster.

The public-hostname requirements cover only URLs that Anthropic fetches. In `inline` mode, and in `explicit_url` mode too, Anthropic compares `issuer_url` as a string, so an internal hostname is allowed. Enter it exactly as it appears in the `iss` claim.